**The 200 response of `GET /v1/organizations/me`**

`GET /v1/organizations/me`, the Claude API's Get Current Organization endpoint, answers a successful request with status 200 and a JSON object. The object describes the organization associated with the authenticated API key. In the example below, `id` holds a UUID, `name` holds the organization's name, and `type` holds the fixed value `"organization"`.

```json
{
  "id": "12345678-1234-5678-1234-567812345678",
  "name": "Organization Name",
  "type": "organization"
}
```